A finance analyst at a sports association pulls one data file at a time, gives it to an AI assistant, and gets useful answers. She is asked by her manager where this could lead. Devan Seamans, Head of Marketing and Technology at YMCA South Australia, spoke about that stage in Anthropic's case study on the organization's use of Claude.

"Claude is already proving what's possible with individual data exports," Seamans said, describing what was happening at the time. He or she who reads further finds the goal stated separately: "The future for us is about Claude becoming embedded infrastructure: a core part of how we operate, report, and serve our communities." The first remark is Seamans's view of results so far, and the second is an aim for YMCA South Australia. The organization's FY27–30 strategy, in which Claude is formally embedded, includes a more integrated data foundation.